The claude-tag-plugins Code of Conduct, in the GitHub repository anthropics/claude-tag-plugins, opens with a pledge by members, contributors and leaders. They commit to making participation in the community a harassment-free experience for everyone, regardless of age, body size, visible or invisible disability, ethnicity, sex characteristics, gender identity and expression, level of experience, education, socio-economic status, nationality, personal appearance, race, religion, or sexual identity and orientation. A second commitment follows: to act and interact in ways that contribute to an open, welcoming, diverse, inclusive and healthy community.